A research assistant for a hobby astronomy site, built in Go, already uses the Claude API compaction beta to get summaries of long sessions. The developer decides to switch to dropping old tool output instead. She swaps the edit in `ContextManagement.Edits` and leaves `Betas` holding `compact-2026-01-12`, assuming one flag covers everything in that field.

The flag has to change too. In the Anthropic Go SDK, the context-editing types `BetaClearToolUses20250919EditParam` (clearing old tool results) and `BetaClearThinking20251015EditParam` (clearing thinking) need the beta `context-management-2025-06-27`. The `compact-2026-01-12` beta is the one for compaction. She can set the right value on `anthropic.BetaMessageNewParams` as a string or as a constant:

```go
Betas: []anthropic.AnthropicBeta{"context-management-2025-06-27"},
// or
Betas: []anthropic.AnthropicBeta{anthropic.AnthropicBetaContextManagement2025_06_27},
```

The request continues to go through `client.Beta.Messages.New`.